# How to page through a memory store's version history (Claude API, beta)

List Memory Versions is the beta Claude API endpoint for reading the version history of one memory store. The route is `GET /v1/memory_stores/{memory_store_id}/memory_versions`, and the path parameter is the store's ID, a value beginning with `memstore_`.

**1. Request the first page.** Leave the `page` parameter out entirely.

```bash
curl "https://api.anthropic.com/v1/memory_stores/$MEMORY_STORE_ID/memory_versions?limit=50" \
    -H 'anthropic-version: 2026-10-21' \
    -H 'anthropic-beta: agent-memory-2026-07-22' \
    -H "Authorization: Bearer $ANTHROPIC_API_KEY"
```

An `anthropic-workspace-id` header is accepted as well, and it is optional.

**2. Pick a page size.** The `limit` parameter accepts values from 1 to 100, and you get 20 if you omit it. One exception applies: when the request includes `view=full`, which adds each version's text to the response, no page carries more than 20 versions.

**3. Read the response.** The `data` array holds one page of `memory_version` objects. The newest comes first, because sorting is by `created_at` descending, and `id` breaks ties between equal timestamps.

**4. Follow the cursor.** Copy the `next_page` string from the response into the `page` query parameter of the following request.

```bash
curl "https://api.anthropic.com/v1/memory_stores/$MEMORY_STORE_ID/memory_versions?limit=50&page=$NEXT_PAGE" \
    -H 'anthropic-version: 2026-10-21' \
    -H 'anthropic-beta: agent-memory-2026-07-22' \
    -H "Authorization: Bearer $ANTHROPIC_API_KEY"
```

**5. Stop at the end.** A `next_page` of `null` means that no further results remain.